**Q: I evaluate models for a living, and I assumed Harvey picked Claude on the strength of its benchmark alone. Was that the whole process?**

No, the benchmark was one of three parts. Anthropic's case study on Harvey, the legal AI company, describes a three-pillar evaluation process. One pillar was BigLaw Bench, Harvey's proprietary benchmark, which measures an AI's ability to complete real-world legal tasks. A second pillar was testing models in real-world product environments. The third consisted of unstructured assessments carried out by both AI researchers and legal researchers. Harvey's evaluation thus combined graded benchmark outputs, behavior inside actual products, and open-ended review by people from both the AI side and the legal side.